The `resources` array of a Claude Managed Agents (beta) session attaches files, GitHub repositories and memory stores. Its entries are resolved during session creation. In this TypeScript SDK call, a bad `file_id` surfaces on `create` itself and not partway through the run, and the same holds for an unreachable repository:

```ts
const session = await client.beta.sessions.create({
  agent: agent.id,
  environment_id: envId,
  resources: [
    { type: "file", file_id: file.id, mount_path: "/data.csv" }
  ],
});
```